**What happens between creating an EFS bucket and using it**

Creating a bucket, a key, and IAM roles in AWS isn't enough for a workspace to store its Sealed Safety Data there. With Enterprise Frontier Safeguards (EFS), a beta feature, Anthropic first inspects the customer-owned Amazon S3 bucket along with its key and the roles for Sealed Safety Data. How you request that inspection depends on where you work. Claude Console users open the **Connect storage** dialog and click **Test setup**. Admin API users send the activate request for the bucket's External Storage record.